Salesforce in Claude, the Claude plugin offered on Team and Enterprise plans, is set up in two stages. First, an admin connects Salesforce for the organization. After that, each user adds the plugin from Customize > Plugins and signs in with their own Salesforce account. The admin's connection comes before the individual user's steps.